**`ccr_agent_deleted` implies detached Bundles**

`ccr_agent_deleted` is the Activity Feed event recorded when a Slack channel or workspace is removed from Claude Tag. Removing a channel also detaches its Claude Tag Bundles, but the feed records no event for each Bundle. Treat `ccr_agent_deleted` as detaching all of them. This matters to anyone tracking changes made in claude.ai or with the Claude Tag API, which is in beta for Claude Enterprise organizations only.